`anthropics/commerce-agents` is the GitHub repository for Claude for commerce, the open-source blueprint for a shopping agent and a merchant agent on Claude. A developer finds the code there, along with setup instructions and safety documentation. Two further pieces belong to the blueprint. One is a set of runnable examples in four industries: retail, travel, telecom, and entertainment. The other is a Claude Code plugin, which scaffolds the same design against the developer's own systems.